After editing the prompt of a Claude-powered language-tutoring bot, a developer sees the share of passing test conversations rise from 70% to 76%. She has 25 conversations and runs each one twice. She wants to know if six points is real or just chance.

The `/claude-api build-eval` workflow gives a quick estimate. For an eval that reports a pass rate, the noise floor, meaning the amount the score can move without any real change, is approximately:

```
noise floor ~ 1/sqrt(n·reps)
```

Here n is the number of cases and reps is the number of repetitions per case. For 25 cases × 2 reps, that is `1/sqrt(50)`, or about ±14 points. Her six-point rise sits well inside that band, so this eval cannot confirm it. Raising n, reps or both shrinks the noise floor.